**Q: Which jobs suit one agent, and which suit a step-by-step pipeline?**

The pattern selection guide in Anthropic's "Building Effective AI Agents" lists four best fits for each.

Single agents work best for:
- customer service processes for well-defined product categories
- document processing with clear business rules
- code review and basic development tasks
- routine analysis and reporting

Sequential workflows, in which steps run in a defined order, work best for:
- multi-step approval processes
- content creation pipelines (draft → review → publish)
- data transformation and validation
- compliance checking with multiple criteria

These lists translate a team's constraints on control, complexity, resources and expertise into architectural recommendations.